Because the data behind a cash forecast affects the width of its confidence bands, the output should record which data sources went in. The accepted ones are a ledger MCP for MYOB, NetSuite, QuickBooks, Xero or Zoho Books; an MCP for PayPal, Shopify, Square or Stripe; or an uploaded CSV as the fallback, and one or more is required. All live connectors are read in a single batch, and with nothing live and nothing attached, Claude should ask for a connection or an income/expense CSV. These rules come from the cash-flow-snapshot skill in Anthropic's Small Business plugin.